**Separating MCP tools from built-in tools in Cowork permission events**

Connectors and other MCP server tools usually show up in Cowork's exported permission decisions under the literal name `mcp_tool`. Filtering on that name alone misses one case: an MCP tool that replaces a built-in tool, `Bash` for example, is recorded under the built-in tool's name. A second attribute reads `"mcp"` or `"sdk_host_builtin_mcp"` for MCP server tools and `"builtin"` for built-in ones. On the `tool_decision` OpenTelemetry event, available to Team and Enterprise plans, the first attribute is `tool_name` and the second is `tool_source`.